**Q: My Claude Code chat has gotten long. Is there a way to condense just a piece of it instead of the whole thing?**

A: Yes. Look for the option named "Summarize from here" in Claude Code's message selector. Version 2.1.32, released on February 5, 2026, added it there to allow partial conversation summarization, so a summary no longer had to cover the entire conversation. If your message selector doesn't list "Summarize from here", check which version you have installed, since the option arrived with 2.1.32:

```bash
claude --version
```